After each upgrade, Marta, a release manager at an online retailer, fills in a spreadsheet by hand that lists which build every session host is running. Twice she has found a host left on the old build days later.

Her hosts are runners, the processes that execute cloud sessions in a Claude Code self-hosted environment (public beta, Team and Enterprise plans). The sample Prometheus alert `ClaudeRunnerVersionDrift` replaces the spreadsheet. It groups the `claude_code_self_hosted_runner_info` series by `version` and counts the distinct versions. When more than one version is present for 30 minutes, it fires at info severity.

```yaml
- alert: ClaudeRunnerVersionDrift
  expr: count(count by (version) (claude_code_self_hosted_runner_info)) > 1
  for: 30m
  labels: {severity: info}
  annotations:
    summary: "Runners are running mixed versions"
```

Like the other sample rules, it is a starting point that Marta can tune for her fleet.